Standalone Claude Science app work isn't deleted when your organization doesn't allow adding it to Claude. It stays on the computer or server where you used the app. You can't open it in the app after December 16, 2026, or after January 8, 2027 for Enterprise. The first step is to ask your admin whether they can allow adding it. A small number of organizations don't have that option yet because of their data and compliance configuration.